**Q: Our `CLAUDE.md` files have gotten bloated over the past year. Can Claude Code help trim them, or is that a manual job?**

The `/doctor` setup checkup, a bundled skill that you run at the Claude Code prompt, includes a pass over them. It looks for local `CLAUDE.md` files that duplicate checked-in ones, and for checked-in `CLAUDE.md` content that Claude could derive from the codebase.

It then considers the always-loaded guidance that remains. Claude offers to migrate that guidance into skills (`SKILL.md` files whose body loads only when used) and into nested `CLAUDE.md` files that load on demand. You see the findings first, and Claude asks for confirmation before it changes any file.